**Q: Someone sent me a file ending in .mcpb. I've never seen one. How do I get it into Claude Desktop?**

That file is an MCP Bundle, a package containing a local MCP server that runs on your computer as a Claude Desktop extension. Any of these three methods installs it:

1. Double-click the `.mcpb` file.
2. Drag the `.mcpb` file into the Claude Desktop window and drop it there.
3. Open **Settings > Extensions > Advanced settings > Install Extension…** in Claude Desktop and select the `.mcpb` file.

Whichever you choose, an installation UI opens, where you review the extension's details and permissions before you finish. Claude Desktop runs on macOS and Windows.